During a fundraising review, a nonprofit director squints at an axis label reading 1200000 and counts zeros. Another chart shows the donor retention rate as 0.452, and a board member asks what that means.

Those raw values are the exact cases that the create-viz skill tells Claude to reformat. The skill is part of Anthropic's Data Analyst plugin, and its code requirements call for numbers to be formatted appropriately:

- Percentages appear as '45.2%' rather than '0.452'.
- Currency appears as '$1.2M' rather than '1200000'.
- Large numbers appear as '2.3K' or '1.5M' rather than '2300' or '1500000'.

Because these rules are part of the skill's template, the director does not have to spell them out when she runs `/create-viz` on her donation data. Under them, her total would read $1.2M and her retention rate 45.2%.